**Q: How am I supposed to control how deeply Claude thinks on the 4.6-and-up models? All my old setup is built around extended thinking.**

Use effort. On Claude 4.6 and later models, the migration path from earlier generations has two parts: replace extended thinking with adaptive thinking, and let effort be the setting that governs thinking depth. So the job is to update your thinking configuration instead of copying it over as is.

Check your requests for `budget_tokens`, the extended thinking parameter, while you are there. Claude 4.7 and later models answer it with a 400 error. The same parameter is called `budgetTokens` in the Java and PHP SDKs and `BudgetTokens` in the C# and Go SDKs.